**Q: As a developer, I want specifics. How big is CLAFTS, and where does it get the context for its drafts?**

CLAFTS (Claude Drafts), the Gmail email-drafting tool that Jared Sires built at Anthropic, runs on roughly 4,300 lines of code, almost all of it written by Claude Code, according to Anthropic's June 5, 2026 article. It pulls context from a shared Google Drive folder and other third-party tools, and it references Anthropic's public documentation through web search. When Anthropic ships a product change, the documentation reflects it and the change is picked up on the next draft. The tool also matches Sires's writing style. Of the product details, Sires said: "I don't need to keep all of that in my head."